**My Claude mobile app has no Code tab at all, and a coworker gets "Not available in this app" instead. Are we both doing something wrong?**

Probably not, and the two symptoms point to different causes. A missing Code tab suggests that your subscription plan or your organization may not include these Claude Code features, so check what your plan makes available. Your coworker's message is another matter. When the screen says **Not available in this app** or **Not available in a mobile browser**, the person to ask is an Owner in your organization, and the question to put to them is whether the organization restricts access to the Claude mobile apps.